**TTL and purging on the Claude API**

TTL, short for time to live, is the span after which retained data is purged. For Claude API features that require storage, Anthropic purges retained data on the shortest practical TTL. Anthropic also aims to give customers control over how long their data is retained. Each feature's own page documents what is held and, where a specific TTL applies, the retention duration.